**If everyone in a big company gets a personal AI assistant, why doesn't the work just finish sooner? What does Asana's product chief say?**

Coordination is the part that fails at enterprise scale, according to Arnab Bose, Chief Product Officer at Asana. Speaking with Anthropic about Asana AI Teammates, he said the industry went individual-first by default because that is technically the easiest problem to solve. In his view AI actually raises the "coordination tax." He gave the case of a marketing manager who drafts a brief in five minutes with an AI agent but is still held up by rounds of reviews and by syncing with a launch timeline that several teams depend on. When each person's assistant works independently, Bose said, the result is more fragmentation.